Forks of the assistant-ui × Claude Managed Agents quickstart should, according to its setup guide, preserve two checks wherever a client supplies an ID. One is specific to downloads: a file is served only if it belongs to the session named in the request. The other covers all routes that touch a session, and passes an ID only when it is well formed, resolves, is owned by the quickstart's agent, has the metadata tag and is not archived. That broader check is the function `ownedSession()` in `lib/owned-session.ts`.